# Exercises: reading test calls through a Claude Enterprise MCP tunnel

A test call is one tool use that an organization member requests from Claude through a connector in claude.ai. The tunnel's proxy, `mcp-proxy`, records it in a `request completed` line.

**Exercise 1.** Write the search for a call made 40 seconds ago, once for Helm and once for Docker Compose.

*Answer.* The call is inside the 2-minute limit, so run:

```bash
# Helm
kubectl -n mcp-tunnel logs -l app.kubernetes.io/component=gateway \
  -c mcp-proxy --prefix --tail=-1 --since=2m | grep "request completed"

# Docker Compose, in the deployment directory
docker compose logs --since 2m mcp-proxy | grep "request completed"
```

**Exercise 2.** The output holds lines for three connectors. Which one counts?

*Answer.* Take the line whose `request_host` is the tested connector's hostname, and read the MCP server's response in `status`.

**Exercise 3.** You see `401` before the member signed in and `202` when the tool ran. Is anything broken?

*Answer.* Nothing is. A pre-sign-in `401` is normal, and `202` at the time of the request, like `200`, shows a working tunnel. A different status for the call, or no line, would mean finding where the request failed.

**Exercise 4.** The tunnel spans three clusters, and one logged `200`. May you stop?

*Answer.* Only if your procedure named that install as the one to test. Otherwise check every cluster's log and repeat the call until each has a new line.

**Exercise 5.** The tunnel's page has no **Connect tokens** section, and the install predates release 3.0.0. Do these steps apply?

*Answer.* They don't. The missing section identifies a research preview tunnel, as a **Beta** badge or **Beta token** would, and those need 3.0.0 or later. Upgrade from research preview or contact your Anthropic account team.